A product manager, Ikenna, hesitates to approve hard limits for a Claude API agent because he fears they will throw away good answers. One published measurement shows how cheap well-placed limits can be.

The Claude Cookbook's Latency Optimization guide, published November 2, 2026, checked three stops (limits enforced from outside the model) against a sweep of 15,172 task runs on Opus 5.5, Sonnet 5.5 and Haiku 5.5. A 60-second timeout would have ended none of the runs. No task used more than 8 of its 16 allowed calls. Only 1 call, on Haiku 5.5, reached the cap of 16,000 output tokens. The stops cost almost nothing while capping how long any user waits.

Those tasks were short and took few calls, and latency changes with service conditions, so Ikenna's team should repeat the count on their own recorded tasks before choosing values.